The `/ip-legal:clearance` skill in Anthropic's claude-for-legal repository expands its trademark sweep when non-English-speaking jurisdictions are in scope. It says an English-only phonetic sweep misses the most common source of cross-border conflicts, and it adds three checks. One is translation equivalents, meaning the mark rendered in the relevant languages. Another is transliteration into the relevant script, such as Cyrillic, Chinese/Japanese/Korean, Arabic, Hangul or Thai. The third is script variations: marks registered in a non-Latin script that sound like the proposed mark when romanized. If Claude cannot perform this cross-language analysis, it is told to say so.